An indie game developer wants a short launch clip in which the title, the character art and the release text each move separately over the studio's theme music. His worry is using up renders on attempts whose timing turns out wrong.

The Orshot connector, which links Claude to Orshot's template-based image, PDF and video generation, lets Claude render true video. Animations and transitions are per element, so each piece of a design can have its own motion. Soundtracks come from the user's brand kit, the set of colors, fonts, images, videos and audio that Orshot uses to keep output on brand.

Free motion previews answer his concern about waste: he can check the movement before he spends a render. He keeps the theme in his brand kit, asks Claude for a motion preview, and renders when it looks right.